The custom-connector skill of Anthropic's Claude for Manufacturing plugin takes the position that "A connector that fails silently is worse than no connector." Its argument rests on visibility. With no connector in place, the missing data shows up as an obvious gap. A connector that has broken without any signal instead produces confident, wrong output, and that output looks exactly like what a working connection would give.